A bike-shop chain's repair estimator runs on Claude Sonnet 5.5, and some branches call the Claude API through a separate, unlinked account. The developer suspects that reasoning vanishes when a job moves between branches, but the responses show nothing unusual.

These drops are silent unless the request carries the preserved-thinking beta header. With it, on the Claude API and Google Cloud Vertex AI, each `thinking` block (the model's saved reasoning) that was removed for account reasons is reported:

```
{"type": "thinking_dropped", "reason": "organization_binding_mismatch", "path": ...}
```

That reason means the block came from an account that is neither the sender nor linked to it. The request succeeds regardless.

Changing `prefix_mismatch_behavior` will not help. That setting governs what happens after a history edit, and this drop comes from routing between accounts. The fix is in the routing: send each job's conversation through the account that produced its blocks, or a linked one.